**Where are connectors, skills, and my scheduled tasks now?**

I'm on Pro and just got the redesigned Claude interface. I wanted to add a connector and check a task I scheduled, and I can't find either.

**Answer:** Open Explore in the sidebar. In the new look, a beta layout for Claude on the web and Claude Desktop on Free, Pro, Max, and Ultra plans, Explore gathers plugins, connectors, and skills, along with other features that come with your plan. Scheduled tasks have their own spot at Explore > Scheduled. They are a paid-plan feature, so your Pro account qualifies, while a Free account doesn't.